**Q: After an `api_error` event shows up in our Claude Code OpenTelemetry logs, how do I know whether the session carried on or just got stuck?**

Look for a completed request that comes after the error:

1. Group the events by `session.id`.
2. Mark a session as recovered if its main conversation has a later `api_request` event with no `request_status` attribute. That attribute marks cancelled or failed responses.

You identify the main conversation by `query_source`, and the value depends on how Claude Code was run. In an interactive terminal session it starts with `repl_main_thread`, so use a prefix match. In a `claude -p` or Agent SDK session it is `sdk`.